# Per call or per client: two ways to set the workspace in the Claude Python SDK

Developer API keys scoped to the organization work in several workspaces, so each Claude API request made with one must carry the `anthropic-workspace-id` header. The Python SDK can attach it at two levels.

**On a single call**, `extra_headers` names the workspace for that request:

```python
client = Anthropic()  # reads ANTHROPIC_API_KEY

message = client.messages.create(
    model="claude-opus-5-6",
    max_tokens=1024,
    messages=[{"role": "user", "content": "Hello, Claude"}],
    extra_headers={"anthropic-workspace-id": "wrkspc_01AbCdEfGhJkLmNpQrStUvWx"},
)
print(message.content)
```

**On the client**, `default_headers` sets it once, and every request from that client sends it:

```python
workspace_client = Anthropic(
    default_headers={"anthropic-workspace-id": "wrkspc_01AbCdEfGhJkLmNpQrStUvWx"},
)
```

The first form suits code that decides the workspace call by call. The second suits a program whose calls all go to one workspace, because no individual call has to repeat the header.

Using neither form with an organization-scoped key produces a 400 `invalid_request_error` whose message starts: "This API key is not scoped to a workspace, so this request must include the anthropic-workspace-id header with the ID of the workspace to use." Adding the header fixes it, and so does moving to a key that is scoped to a workspace. A value that isn't a valid ID draws the same status and type with a different message: "anthropic-workspace-id header must be a valid workspace ID."

With a key scoped to one workspace, you can drop `extra_headers` altogether. If the header stays, it has to name that key's workspace. Keep it off Admin API requests, which refuse it.